The openshell-policy threat model in anthropics/claude-quickstarts lists who is not trusted when Claude Managed Agents tools run in NVIDIA OpenShell sandboxes. The agent is untrusted, as is everything it reads and every process in its sandbox. Whoever can create sessions is also untrusted, with one allowance: they may choose among the environments and agents that the operator listed.